A request can leave a Claude Managed Agents (beta) sandbox without a credential and still arrive authenticated. If it is a `git pull`, a `git push` or a GitHub REST call on an attached repository, it gains the `github_repository` resource's `authorization_token` on the way out. If it is an MCP tool call, it gains the credential stored in the vault. Both additions happen outside the sandbox, in Anthropic-side proxies: the git proxy in the first case and the proxy for MCP tool calls in the second.